Explicit state handles, as described in SEP-2567 (a Model Context Protocol proposal created on 2026-03-11), are server-minted identifiers that the model threads through later tool calls. They are a tool-design pattern and not a new MCP protocol construct, so no schema or wire format exists for them. What SEP-2567 actually changes in the protocol is the removal of sessions. With sessions gone, handles remain as the way to express state that spans several calls.